Moving-day inventories at a relocation company are drafted by an agent and checked automatically. The job queue must know, after each check, whether to release the worker slot or keep waiting.

In Claude Managed Agents (beta, header `managed-agents-2026-04-01`), a grader scores the work against a rubric and the `result` field of `span.outcome_evaluation_end` says what happens next:

- `satisfied`: the session transitions to `idle`.
- `failed`: the session also transitions to `idle`; the rubric did not apply to the deliverables.
- `max_iterations_reached`: one final acknowledgment turn follows, then `idle`, and no further evaluation runs.
- `needs_revision`: the agent starts a new iteration cycle.

The queue should keep waiting on `needs_revision`. On `max_iterations_reached` it should expect one more turn but no additional grade. A fifth value, `interrupted`, appears when the session is interrupted while an outcome is active.